**Pyright LSP for Claude Code: what does it actually do? And does it need type hints everywhere?**

Four key features are named in the plugin's Claude marketplace listing:

- Static type analysis without runtime execution, so your code is examined without being run.
- Real-time detection and reporting of type errors.
- Code diagnostics and quality feedback.
- Type inference for unannotated code.

The last item answers your second question. Code without type annotations is still covered, because Pyright, Microsoft's static type checker for Python, infers types where none were written. The Pyright LSP plugin integrates that checker into Claude Code as a Python language server.